Over one long weekend, Marcus, a freelance developer, got three fixes merged into Model Context Protocol (MCP) repositories. He would now like to join the GitHub organization so that he can help triage issues.

The role he wants is Member on the MCP Contributor Ladder. Its requirements are:

* Several contributions to MCP, including at least one merged pull request or accepted contribution.
* Ongoing engagement over 2-3 months rather than one-off contributions.
* Two-factor authentication enabled on GitHub.
* No objection from existing Members within 7 days of nomination.

Marcus meets the first point, but a single weekend is not ongoing engagement. He should keep participating for at least 2-3 months, turn on two-factor authentication, and find the sponsorship that the role also needs. The time is a minimum, and advancement is discretionary.